`ANTHROPIC_DEFAULT_OPUS_MODEL`, when set without `ANTHROPIC_DEFAULT_SONNET_MODEL`, does more than pin the `opus` alias in Claude Code on Amazon Bedrock. It counts as selecting a primary model for background tasks such as session title generation, so those tasks use the selected model. Claude Code treats it this way because the built-in Sonnet model may not be enabled in an account that steers its own Opus.